# Troubleshooting: I can't find the monthly API credits for my Claude plan

**Symptom.** You have a Claude Max, Ultra, or Team plan, and you've been reading your plan invoice or your Claude account's billing page in search of your monthly API credits.

**Check the plan.** Monthly API credits are offered for Max, Ultra, and Team plans. Confirm that your subscription is one of those three.

**Check the location.** The credits are displayed in the Claude Console. Both your Claude account and the Console have a page called Settings > Billing, so it is easy to open the wrong one. The page in your Claude account holds the Invoices section for a Pro, Max, or Ultra plan bought on the web. The page in the Console organization linked to your plan lists the credits.

**Fix.**

1. Go to the Claude Console.
2. Make sure you're in the Console organization that is linked to your Claude plan.
3. Open Settings > Billing.

All credits appear there, the monthly API credits among them. Each one shows two details: its amount and its expiry date.

**Related worry: "Will my API calls be billed to my subscription?"** No. API usage in the linked Console organization is never charged to your Claude plan.

**Related worry: "Then why do I have a second receipt this month?"** On Pro, Max, and Ultra plans bought on the web, a second receipt comes from usage credits, a separate thing from monthly API credits. If you've enabled usage credits, each purchase is charged apart from the subscription and gets its own receipt, including purchases that auto-reload makes automatically and any usage bundles you buy.